An application security lead is designing a program for internal agents that will launch after a long rollout. His main safeguards are carefully written prompts and a rigid step-by-step framework, sized to what the model manages this week.

Jason Clinton, Anthropic's Deputy CISO, warns in his CISO guide to agentic AI that a program designed for what the model can do today will be behind by the time it launches. He advises designing for where the model will be in six months. Increased model intelligence enables more degrees of freedom and makes elaborate scaffolds with meticulous prompts obsolete. Controls that lean on those scaffolds will be cut out of agents in future generations of internal applications, which leaves the security team without a control point.